**Am I right that I can try out a Speko voice agent in Claude without it actually calling anyone?**

That's right. Through the Speko plugin in the Claude marketplace, Claude can build a voice agent, an agent of the kind that makes and takes phone calls, and then test it in a simulated conversation. Speko's listing notes that in this simulation "no phone rings". You can therefore see how the agent handles a conversation during testing without placing a real call to any number.